**A Python call that scopes an instruction to one reply**

To have Claude Opus 5.6 receive a system instruction for the current turn only, a request must opt into a beta. The Python SDK accepts it through `betas`:

```python
client = anthropic.Anthropic()
response = client.beta.messages.create(
    model="claude-opus-5-6",
    max_tokens=4096,
    messages=[
        {"role": "user", "content": "Summarize the release."},
        {"role": "system", "clear_at": "next_user_message",
         "content": "Use three sentences."},
    ],
    betas=["mid-conversation-system-clear-at-2026-08-21"],
)
```

Without that beta value, the Claude API refuses the `clear_at` field with "Extra inputs are not permitted". Raw HTTP requests send the value in the `anthropic-beta` header, and Bedrock InvokeModel (`bedrock-runtime`) requests put it in the body's `anthropic_beta` array. The feature is called turn-scoped system messages.